`deny` is the answer to give a paused tool call when nobody is watching a Claude Managed Agents (beta) run. Such pauses occur under the `auto` permission policy, which lets a call wait for approval from the application's event loop. The other answer, `allow`, must never be sent to every paused call. In the Java SDK, `auto` is set with `BetaManagedAgentsAutoPolicy` and requires version 2.63.0 or later.